**Where does the budget go? Rebuilding a Messages API research script as a Managed Agent**

Suppose a script calls Claude Sonnet 4.6 through the Messages API with `thinking={"type": "enabled", "budget_tokens": 12000}`. That is extended thinking, where the developer fixes a token budget for reasoning. The owner wants to rebuild the script on Managed Agents and looks for the matching field.

There isn't one. Setting a thinking budget belongs to the Messages API alone. In Managed Agents the developer sets effort on the agent's model. Managed Agents handles the thinking mode itself: on Claude 4.5 models it turns on manual thinking with a fixed budget that can't be changed, and on newer models it uses adaptive thinking.

If the script stays on the Messages API instead, the budget still has a limited future. Extended thinking is accepted by Claude Mythos Preview, Claude Opus 4.5 and Claude Haiku 4.5, and by Claude Opus 4.6 and Claude Sonnet 4.6, where its status is deprecated. It runs on the Claude API, Amazon Bedrock, Claude Platform on AWS, Claude Models on Google Cloud and Microsoft Foundry, each with its own model list. Claude 4.7 and later models refuse it with a 400 error.

For any model that takes both modes, the recommended choice is adaptive thinking, with effort as the lever for depth and cost. The edit has three parts: delete `budget_tokens`, replace `"enabled"` with `"adaptive"`, and select an effort level. The `thinking` argument in Python becomes:

```python
thinking={"type": "adaptive"}
```

Some behavior differs after this change, so the owner should review outputs and not assume they match. On either route, effort takes over the job that the number 12,000 used to do.